**Q: We're exposing a CI run and a bulk import of customer records as MCP tools. Are those the kind of thing MCP Tasks is for?**

Both fit well. MCP Tasks, the Model Context Protocol extension that returns a durable handle instead of blocking, suits long-running operations that take minutes or hours. CI pipelines, batch data processing and model training jobs are typical examples.

Your import falls into a second category: batch operations that work through many items, such as bulk imports and mass updates, where partial progress means something. For those, the task's status messages can report how far the work has gotten while the client polls with `tasks/get`.